The `messages.parse()` method of the Python and TypeScript Claude SDKs has two failure behaviors that calling code should handle. JSON that is cut short makes it raise an error. Empty `content` leaves `parsed_output` null instead. Both conditions can occur in a `schema_enforcement_failed` response, which Claude Opus 5.6 and Claude Sonnet 5.6 return when structured output never matches the schema.

```python
if response.parsed_output is None:
    ...  # content was empty; check response.stop_reason
```